**On-call keeps getting confused: sometimes our Claude Sonnet 5.5 history changes on purpose, sometimes it's a bug. What should the logs call out?**

Have them name compaction explicitly as the one sanctioned boundary where the conversation prefix legitimately changes. The prefix is what was already sent ahead of a `thinking` block, and with preserved thinking the Claude API checks each replayed block against it. An integration should otherwise leave sent content alone.

Emit a clearly labeled log line whenever a compaction happens. On-call then has a simple test: a prefix change that lines up with a compaction entry is expected, and one that doesn't is an edit to investigate, such as truncation, a re-rendered system prompt or an old tool result trimmed after the fact.